Your own digests should appear on the images when you render the Helm chart of a Claude Enterprise MCP tunnel that uses images built for a forward proxy. Getting there takes a `repository` and a `digest` per image in `values.yaml`, plus a pull Secret that exists before you deploy and is listed in `imagePullSecrets`. Reuse the `gateway` and `tunnel` keys already in the file. The proxy image, `tunnel-gateway`, is set at `gateway.image`, while `tunnel-client` is set at `tunnel.client.image`.